**Q: I'm new to managing Claude agents with Terraform. Can I stop an agent from fetching links that people paste into their messages, and can I make that selective?**

You can turn it off, but the setting is all or nothing. The Anthropic Terraform provider's `anthropic_beta_agent` resource has a block at `tools.agent_toolset_20260401.configs.web_fetch.url_sources.user_input`, which controls whether URLs in the text of user messages may be fetched. It offers two options: `all`, the default, and `none`. Its sibling blocks `server_tool_results` and `client_tool_results` also accept an `only` or `except` list of tools, but `user_input` has no such list.

To block URLs from user messages, put this inside `url_sources`:

```terraform
user_input = { none = {} }
```